The asset-class bridge is how the tres-rollup-rules skill, in the TRES Finance plugin for Claude Code, connects user requests to rule shape. Users think in asset classes ("roll up all our USDC"), but a rollup rule, which consolidates repetitive sub-transactions, targets one asset key. When the user scopes by class, Claude may group by `asset__asset_class__symbol` first to prioritize. It must then expand each promising class into concrete asset keys and propose one rule per (wallet, assetKey, platform, direction). The report surfaces sibling keys on the same wallet, showing which variants each rule does and does not cover.